"We're on Microsoft Foundry" is all the ticket says. A developer at a museum ticketing company is adding current exhibition news to a Claude assistant and would like the search results trimmed before Claude reads them. She has to ask one more question first: is the deployment hosted on Azure or hosted on Anthropic?

Claude's web search tool is available through the Messages API on all models under both hostings, but the listings differ. For Microsoft Foundry hosted on Azure, only the basic version, `web_search_20250305`, is offered. It comes without dynamic filtering, the feature of `web_search_20260209` and later in which Claude writes and runs code to filter results before they reach the context window.

The availability listing for Microsoft Foundry hosted on Anthropic shows Messages API support on all models and does not carry that note. On an Azure-hosted deployment, she should build with `web_search_20250305`.